At a language school, a developer has piled four values from each Anthropic record into one object: the value an admin stated about a security control, its end date, the earlier value, and the verb describing the change. Queries now mix old and current values.

For an `org_security_control_attestation_updated` activity from the Compliance API, Anthropic's mapping to the Open Cybersecurity Schema Framework (OCSF) 1.6.0 splits them in two. Details of the current attestation (a person's statement about a control) go under `entity.data`: `status` becomes `entity.data.status`, and `review_date`, the attestation's end date, becomes `entity.data.review_date`. The value before the change, `previous_status`, becomes `unmapped.previous_status`, and the raw `action` becomes `unmapped.action`.

All four are copied unchanged. If one of these fields is absent or `null` on an activity, leave out its OCSF attribute.